A developer debugging a Zoom Video SDK app on iOS may meet a failed join with a token/auth error, media controls that seem stuck, video tiles or a participant list out of sync, or trouble with the binary at build time or runtime. These four symptoms are the headings of one document, titled "iOS Common Issues". It belongs to the Video SDK skill of the Zoom plugin, a Claude plugin for planning, building and debugging Zoom integrations, kept under `partner-built/zoom-plugin` in the anthropics/knowledge-work-plugins repository on GitHub.